A Windows endpoint administrator, Marek, has been asked to take Claude's answers out of the activity logs while keeping people's questions. His habit is to push such changes through a per-user registry policy.

That location is wrong for this setting. In Claude Desktop on third-party (3P), version 2.37337.1 or later, `OTEL_LOG_ASSISTANT_RESPONSES` set to `0` redacts model response text in the OpenTelemetry export, provided `rawApiBodies` is left out of `otlpContentCapture`. The variable belongs in the `env` block of the highest-priority Claude Code managed settings on the device, not in a per-user Windows registry policy.

Marek also has to be careful when he deploys it. New Claude Code managed settings can replace Claude Desktop's policy, and that includes the sandbox. He should therefore follow the documented procedure "Add a key to Claude Code managed settings" instead of improvising a new set of managed settings.